**Q: I've got Claude Tag Admin on my role and two tasks left: change how long Claude Tag sessions are kept, and install the Claude GitHub App. That permission should cover both, right?**

It covers neither. The **Claude Tag Admin** permission on the Enterprise plan leaves both tasks out, and each has its own requirement.

Changing **Retention period for Claude Tag sessions** needs the Owner role, or a custom role that sets **Privacy** to **Can manage**. If your role doesn't have that setting, the change has to come from someone whose role does, or from an Owner.

Installing the Claude GitHub App depends on GitHub permissions instead of your Claude role. It needs an owner of your GitHub organization.